**Reviewing a teammate's pull request that sends tool output back to code Claude paused. What should I check on that follow-up request?**

Check three things. They apply to programmatic tool calling on the Claude API, where Claude calls your tools from code using the code execution tool at version `code_execution_20260120` or later.

1. **Message content.** The user message carrying the result may hold `tool_result` blocks and nothing else.
2. **Container.** The request must pass the `container` ID from the paused response. A continuation with pending programmatic calls and no container ID is rejected.
3. **Tools.** Send the same `tools` array as the original request, because the paused code needs the code execution tool in order to resume.

The request also carries the full conversation history. Look at timing as well: a pending call times out after about 4 minutes and raises a `TimeoutError` inside Claude's code.